**Q: What is the road trip planner in the Claude quickstarts repo, and what would I learn from it?**

The road trip planner lives at `managed-agents/roadtrip-planner` in the `anthropics/claude-quickstarts` GitHub repository. It is a Next.js chat app built directly on a Claude Managed Agent session. It uses no chat framework and no database, because the session's event log serves as the app state.

The project teaches four Managed Agents features:

- streaming session events with `event_deltas`
- setting `injection_location` on vault credentials, which controls where in a request a key is placed
- overriding agent settings per session with `agent_with_overrides`
- defining `multiagent` coordinator rosters, which let one agent hand work to another

Its CLAUDE.md adds that any change needing a database does not belong in this quickstart.